Who may search firm data through Claude, and what each person gets back, is settled at two levels. A tenant administrator chooses which people can use the connector and which capabilities are turned on. Each signed-in user then receives only results they are authorized to see. These are the firm governance features of the Litera connector for Claude.